A media company standardized on signing in through the operating system's account handling, but one editor's machine kept reporting that the OS identity broker was unavailable. The editor had a deadline, and the device could not be brought up to the broker's requirements in time.

In Claude Desktop on 3P with Microsoft Foundry, the sign-in method comes from `inferenceFoundryAuthFlow`, which accepts `device-code`, `browser` or `broker`. To unblock a device that cannot meet the broker requirements, set the key to `browser` for that device instead of `broker`. The browser flow needs `http://127.0.0.1/callback` registered under **Mobile and desktop applications** on the app registration. The broker relies on Web Account Manager on Windows or Company Portal on macOS, and it does not work on Linux.